**The return type `Annotated[CallToolResult, Forecast]`**

`Annotated[CallToolResult, Forecast]` tells the Python SDK for the Model Context Protocol (MCP), version 2.4.0 or higher, two things about a tool. The first item says that the tool builds its own `CallToolResult`. The second item names the Pydantic model that describes the structured content, the JSON part of the result. In the weather server tutorial, `get_forecast` uses `Forecast` in that position, and `get_alerts` is declared with `Annotated[CallToolResult, Alerts]`.

```python
async def get_forecast(
    latitude: Annotated[float, Field(ge=-90, le=90, description="Latitude of the location")],
    longitude: Annotated[float, Field(ge=-180, le=180, description="Longitude of the location")],
) -> Annotated[CallToolResult, Forecast]:
    """Get weather forecast for a location."""
    ...
```